Four events keep work moving around the loop without a traditional handoff. The requirements and design pass starts when intent.md is accepted, plan mode starts when spec.md is approved, and the pipeline starts when a PR is merged. The next intent.md gets written when a control band is breached in production. The principle behind this chain, that committing an artifact initiates the following stage, comes from Anthropic's August 2026 playbook on the AI-native software development lifecycle (SDLC).